Two of the platforms for Claude Managed Agents (beta) have Amazon or AWS in their names, and they differ on the built-in web tools. Fetching a URL with `web_fetch` and searching with `web_search` are ruled out on only one of them, Amazon Bedrock. The other shares its support listing with the Claude API and has no such restriction noted: Claude Platform on AWS.